`MockTransport`, `vcr`, `respx` and `pytest_httpx` / `httpx_mock` are the search signals for HTTP mocking in a project that is upgrading the `anthropic` Python SDK from 0.x to 1.x. Mocking that works by patching `httpx` no longer sees the SDK's requests after the upgrade, since 1.x sends them through `httpx2`, the maintained fork of `httpx`. The loss is silent, which is why these names are searched for explicitly.